**`--format text` in MCP Inspector load tests**

`--format text` makes an MCP Inspector command-line load test (a `tools/call` run with `--load`) print its end-of-run summary as a short, readable table on stdout. You get the same table without the flag when no `--format` is given and stdout is a terminal. The table is coloured unless `NO_COLOR` is set. mcpdo, which runs load tests against an open connection inside its daemon, prints an identical table. The Inspector web client does not use stdout for this and renders the summary as tables on screen.

```bash
mcp-inspector --cli <server> --method tools/call --tool-name search \
  --tool-arg query=mcp --load --format text
```